"We signed the health-data contract with Anthropic, so patient records shouldn't block us," argues a developer at a home-nursing agency whose visit-summary tool sends patient details to Claude. If that fails, she plans to move the tool to a cloud provider.

Neither idea gets her Enterprise Frontier Safeguards (EFS), the beta program she wants. On Claude Platform, accepting the EFS terms gives access only to organizations that don't process protected health information (PHI). Her contract, a Business Associate Agreement (BAA) with Anthropic, leaves that rule unchanged. An organization that has HIPAA readiness turned on is also unable to get EFS.

The cloud fallback fails too. For a company with a BAA, EFS is not currently available on Amazon Bedrock or on Claude Models on Google Cloud (Google managed).